# Code review: Activity Feed request for Claude Platform on AWS

The change under review adds a raw HTTP call meant to fetch `anthropic_access` events, the Access Transparency records of Anthropic personnel viewing your data, from the Compliance API Activity Feed. It authenticates with a Compliance API key and sends:

```http
GET /v1/compliance/activities?activity_types[]=anthropic_access
Host: aws-external-anthropic.{region}.api.aws
```

**Authentication.** Claude Platform on AWS doesn't use a Compliance API key for this call. Sign each request with your AWS credentials, and grant the IAM principal `aws-external-anthropic:ListComplianceActivities`.

**Query string.** Literal brackets will cause a signature mismatch. Write the filter as `activity_types%5B%5D=anthropic_access` and make sure it stays encoded. The filter itself is optional, and it is the right choice here because you want Access Transparency events alone.

**Header.** Add `anthropic-version: 2023-06-01`. The method, path and host pattern are correct. Send the request over HTTPS, with `{region}` set to a region where you have a workspace.

The corrected request, before signing:

```http
GET /v1/compliance/activities?activity_types%5B%5D=anthropic_access
Host: aws-external-anthropic.{region}.api.aws
anthropic-version: 2023-06-01
```

**Response handling.** Please don't treat an empty list as a configuration failure, since receiving a list at all shows that the Compliance API is on. The off state appears as a 400 error, `Compliance API is not enabled for this organization`. Tell the operator to switch on the **Compliance API** toggle, wait about 1 minute, and retry. When an event does come back, it means someone at Anthropic viewed the data, so point the operator to the reason codes for the explanation.